**`disable_operator_only_auth`**

`disable_operator_only_auth` is the API name of the Claude Console setting **Disable operator-only tokenless authentication**. Turning it on stops your operator service account from billing Linked billing customers without their own access tokens (Claude Platform OAuth, beta). Open the app's **Client authentication** tab, find the setting under the operator service account, turn it on, and confirm in the dialog box. Turning the same setting off returns the app to the default.